**The Zoom Windows Meeting SDK as a tree of singletons**

Anthropic's knowledge-work-plugins repository on GitHub contains a partner-built Zoom plugin, and one of its documents is titled "Singleton Hierarchy: Navigation Guide". The guide describes the Zoom Windows Meeting SDK as following a service locator pattern. The SDK is a tree of singletons, and a developer begins at a root service and moves downward until reaching the feature needed. In the guide's words, "You don't construct objects; you traverse to them."

The guide counts the tree as 4 levels deep. Level 0 holds the global factory functions in `zoom_sdk.h`, and these lead to five Level 1 services: `IAuthService`, `IMeetingService`, `ISettingService`, `INetworkConnectionHelper` and `ICustomizedUIMgr`. A leaf is an interface with nothing beneath it, and `INetworkConnectionHelper` is already a leaf at Level 1.

`IAuthService` has two children at Level 2. `IDirectShareServiceHelper` is a leaf. `INotificationServiceHelper` continues to `IPresenceHelper` and then to `IBatchRequestContactHelper`, which is the route for batch inviting contacts. That feature therefore belongs to the auth service and is not found under the meeting service.

`ISettingService` is flat. All seven of its children are leaf setting contexts: `IGeneralSettingContext`, `IAudioSettingContext`, `IVideoSettingContext`, `IRecordingSettingContext`, `IShareSettingContext`, `IStatisticSettingContext` and `IWallpaperSettingContext`.

`ICustomizedUIMgr` is the root for Custom UI Mode. The guide marks its three Level 2 objects, `ICustomizedVideoContainer`, `ICustomizedShareRender` and `ICustomizedImmersiveContainer`, as factory-created.